**Buy usage credits** is a conditional step in the setup of Claude Tag, which is Claude working in a team's Slack channels. It adds credits to the organization's usage balance, the pool that Claude's channel work draws from. The setup page at `claude.ai/admin-settings/claude-tag` shows it only when three things are true: the organization is on a Team or self-serve Enterprise plan, pays by card in US dollars, and has no usage credits. The Owner running setup enters an amount and clicks **Buy now**, which charges the saved payment method. Clicking **Skip** continues without buying, and credits should then be bought at `claude.ai/admin-settings/usage` before the team starts tagging Claude.